**Comparison: Lovable, Replit and Cursor by Audience and Scale**

Three companies profiled on Anthropic's Problem Solvers page (claude.com/problem-solvers) make tools for building software. They differ in whom they address and in how Anthropic reports their size.

| Company | Featured leader | Who builds with it | Scale, as Anthropic reports it |
|---|---|---|---|
| Lovable | Anton Osika, co-founder and CEO | Anyone, through conversation, with no engineering team required | Millions of people on the platform two months after launch |
| Replit | Michele Catasta, President & Head of AI | Anyone with an idea, in natural language, with no coding experience required | Over 50 million users |
| Cursor | Michael Truell, co-founder and CEO | Engineers and less technical builders | From 15 people to 700 in two years, serving over 60% of Fortune 500 companies |

The figures in the last column measure different things. Lovable's describes the people on its platform at one early moment, two months after launch. Replit's is a count of users. Cursor's 15 and 700 are headcounts of its own staff, and its reach is expressed as a share of the Fortune 500. Cursor worked with Anthropic for most of the two years in which that growth happened.

Lovable and Replit each remove a prerequisite: an engineering team in Lovable's case and coding experience in Replit's. Catasta ties that goal to the choice of model. "To remove the barrier of entry to coding, the model makes the difference," he said. "Anthropic continues to have the best coding models on the market." The ranking is Catasta's own assessment, and he names no specific model version.